Fixed cardinality, an undefined lifetime, and list endpoints whose results are uncacheable across session boundaries are three constraints that the session abstraction placed on the Model Context Protocol (MCP). The argument for dropping sessions is that these constraints came without a matching benefit, because explicit identifiers are able to serve application state instead. That argument belongs to SEP-2567, "Sessionless MCP via Explicit State Handles", created on 2026-03-11.